# What a Tool Loop Must Handle on Claude Opus 5.6

A tool loop is the application code that reads a response, runs the tool calls it is responsible for, and sends results back. Three differences from Claude Opus 5.5 affect that code on Claude Opus 5.6.

**The schema is checked more strictly.** With structured outputs or strict tool use, Claude Opus 5.6 returns a 400 error for most keywords that aren't part of JSON Schema. This property definition uses one of them:

```json
{"type": "string", "nullable": true}
```

Remove or replace `nullable` and similar keywords even if Claude Opus 5.5 accepts them.

**A response can fail its schema.** In rare cases a response from Claude Opus 5.6 doesn't match the schema and ends with the stop reason `schema_enforcement_failed`, which Claude Opus 5.5 doesn't return. Check for it before parsing JSON or running a strict tool call. This Python helper takes a decoded response body:

```python
def schema_failed(body: dict) -> bool:
    return body["stop_reason"] == "schema_enforcement_failed"
```

Amazon Bedrock returns an error instead of this stop reason, so Bedrock code needs to handle the case in its error path.

**One response can mix tool kinds.** Claude Opus 5.6 calls server tools and client tools in the same response more often than Claude Opus 5.5. An application can be affected by this even when the API reports no error, so review any loop that supports both kinds.

Loops that drive computer use on Amazon Bedrock need one more change. The `computer_20251124` tool, which Claude Opus 5.5 accepts there, gets a 400 error from Claude Opus 5.6. Move to the `computer_toolset_20260801` toolset and update the agent loop to match.